An edit to a Claude API agent can be reviewed the way a code edit is, provided the agent is defined by a file in the repository. The same holds for environments, skills, memory stores, deployments, and vaults. Something then has to read those files, create the resources they describe, and update them later. In the `ant` CLI that job belongs to `ant apply`, and you need version 1.30.0 or newer of the CLI to run it.